Red Team Access in Anthropic's Cyber Verification Program (CVP) asks a cybersecurity or penetration testing firm for one proof from a list of four. The options are a CVE Numbering Authority listing, full membership in the Forum of Incident Response and Security Teams (FIRST), a recent CVE credit, or a testing accreditation such as CREST, CHECK, or FedRAMP 3PAO. Whichever the firm chooses must be in the firm's own name. Having one of these doesn't guarantee approval.